Priya builds an iPhone app for a small gym chain and has started using Claude Code in her project. She wants it to have code intelligence for the language her app is written in, and she would prefer an add-on that Anthropic itself maintains.

The plugin that fits is swift-lsp. It provides the Swift language server, SourceKit-LSP, for Claude Code, which gives code intelligence for Swift projects. It lives in the `/plugins` folder of Anthropic's `anthropics/claude-plugins-official` repository on GitHub. That location answers her second concern: the repository describes `/plugins` as the folder for internal plugins developed and maintained by Anthropic, while `/external_plugins` holds third-party plugins added earlier, along with Anthropic's channel plugins. Priya opens `plugins/swift-lsp` and reads its README for the setup steps, since SourceKit-LSP comes with the Swift toolchain.